A brewery-equipment maker keeps its repair tickets behind a private MCP server inside the office network. Its service-advice agent runs through Claude Platform on AWS and can't reach that server, so an engineer proposes moving command execution onto an office machine.

That move wouldn't open the connection. In Claude Managed Agents (beta), Anthropic connects to the agent's MCP servers; the worker program of a self-hosted sandbox does not. The feature for reaching a private MCP server is an MCP tunnel, and MCP tunnels are available only on the Claude API. Picking a cloud environment or a self-hosted sandbox leaves that limit in place, on Claude Platform on AWS and on Claude Models on Google Cloud (Anthropic managed) alike.

On the Claude API, a tunnel works with either environment option. MCP tunnels are in research preview, so the team would first have to request access.